Nadia helps run a lively Model Context Protocol (MCP) discussion community that has talked through many pain points without shipping anything. A newcomer asks whether it will be shut down once its first topic is exhausted, and she wants a correct answer.

Her community is an MCP Interest Group (IG), which exists to collect problems through discussion. SEP-1302, an MCP proposal created on 2025-08-05, says an IG is retired only when community moderators or core+ maintainers decide that it is not meeting expectations. Those expectations are at least one substantive thread or conversation per month, and/or a live meeting attended by 3 or more unaffiliated individuals.

Successful Interest Groups therefore live on in perpetuity, and finishing a topic does not end one. SEP-1302 is a Final historical record, so later changes are not reflected in it.